A quality assurance auditor notices that the enrollment number in a protocol draft looks suspiciously round and that the reference list seems thin. He wants to know what standard the draft was meant to meet.

The draft came from Step 4 of the clinical-trial-protocol skill in Anthropic's anthropics/healthcare repository, whose quality checks are verified before finalizing. They require that the sample size calculation completed successfully, or that the step fell back with a disclaimer. The sample size section must use the actual values from the calculation JSON file, which Step 4 creates as `waypoints/02_sample_size_calculation.json`. Section 10 must include all operational subsections, and Section 11 must include 30-60 references organized by category.

He can compare the protocol's figures against that JSON file, look for the fallback disclaimer if the calculation failed, and count the categorized references.